# Briefing: External Tools in the `engineering-workflow` Template

**What it is.** `engineering-workflow` is the full-featured template plugin in `example-plugins.md`, a reference file of the create-cowork-plugin skill. The skill belongs to the cowork-plugin-management plugin in Anthropic's knowledge-work-plugins repository. Alongside its skills, the template includes `agents/ticket-analyzer.md`, `hooks/hooks.json`, `CONNECTORS.md` and `.mcp.json`. A single tool category, the project tracker, can be traced through the last three of those files.

**In the hook.** `hooks/hooks.json` defines a `SessionStart` hook with `"matcher": ""`. Its `hooks` array holds one entry, which echoes sample sprint and standup details and uses the tracker placeholder:

```json
{
  "type": "command",
  "command": "echo '## Team Context\n\nSprint cycle: 2 weeks. Standup: daily at 9:30 AM. Use ~~project tracker for ticket management.'",
  "timeout": 5
}
```

**In the connector list.** A placeholder is a category name prefixed with `~~` that stands for whichever tool the user connects. `CONNECTORS.md` pairs `~~project tracker` with Linear as the included server and gives Asana, Jira and Monday as other options.

**In the server configuration.** `.mcp.json` declares the matching server under `mcpServers`:

```json
"linear": {
  "type": "sse",
  "url": "https://mcp.linear.app/sse"
}
```

**The other two categories.** For `~~chat`, Slack is included and Microsoft Teams is the alternative; the `slack` server has type `http` and the URL https://slack.mcp.claude.com/mcp. For `~~source control`, GitHub is included, with GitLab and Bitbucket as alternatives; the `github` server also has type `http`, at https://api.githubcopilot.com/mcp/.